The no-change rebuild control applies when the thing being tuned in a Claude cost search is itself a stochastic generation, for example a built index or wiki as opposed to a fixed prompt. The artifact is rebuilt with nothing edited, and the resulting differences measure build variance. This control has to be run before any edit to the artifact is judged.